Before Anthropic can work through the transcripts or review role of a Claude Platform customer's Enterprise Frontier Safeguards (EFS) S3 bucket, it presents an external ID and declares the session's job. The external ID is `anthropic-efs:${OrganizationId}` when no user profile ID exists and `anthropic-efs:${OrganizationId}:${UserProfileId}` when one does, checked as `sts:ExternalId` on `sts:AssumeRole`. The declared job is the source identity, which ends up in CloudTrail. Each role permits just three values through `sts:SetSourceIdentity`. For the review role, they are:

```yaml
sts:SourceIdentity: [anthropic-efs-review-cases, anthropic-efs-review-responses, anthropic-efs-review-removal]
```